**Routing Claude Code events into a SIEM**

The route from Claude Code to a SIEM depends on where sessions already export. If they send telemetry to the Enterprise Admin Console's collector, that collector should forward events to the SIEM, and the setup below doesn't apply. Other sessions have two possible destinations: an OTLP receiver on the SIEM itself, or an OpenTelemetry Collector that passes events to the SIEM's native ingest API. The address of either one goes in `OTEL_EXPORTER_OTLP_LOGS_ENDPOINT`:

```json
{
  "env": {
    "OTEL_EXPORTER_OTLP_LOGS_ENDPOINT": "https://siem.example.com:4318/v1/logs"
  }
}
```